**400 from `POST /v1/messages/batches`. Which specific codes should I switch on?**

For the Create a Message Batch endpoint on the Claude API, four endpoint-specific codes come with HTTP status 400. Each appears as the value of `error.details.error_code` in the response body:

- `claude_code_key_creator_not_member`
- `cmek_key_disabled`
- `organization_on_hold`
- `workspace_human_review_disabled`

All four share the same status, so branch on the code string and not on the number 400. The last one is returned when the request's Workspace has Human Review turned off, and it is resolved by using a Workspace that has Human Review on. Keep a default case too, since the general HTTP errors that apply to any API method can also come back from this endpoint.